**Harmless-looking scripts keep getting refused**

Amara, a release engineer, keeps rewriting Claude's shell commands by hand. In her worktree-isolated Claude Code session, commands that involve git are refused, and the refusals contain the words `computed at runtime`.

An update ends this workaround. Before Claude Code v2.1.345, the worktree isolation checks also refused a command when Claude Code couldn't tell from the command's text where git would run. Check the refusal message for any of these:

- `verify`
- `verified`
- `computed at runtime`
- `hands text naming git to a shell`

If one appears, update Claude Code to v2.1.345 or later.

Other refusals still apply after the update. A command that would run in the main checkout, or a Bash or Monitor command that points git there, is refused in a session isolated in a worktree, and that message tells Claude how to proceed.